**Field reference: the four result types of the Claude Message Batches API in TypeScript**

Each request in a message batch yields one result, and the field `result.result.type` says what happened to it. With the TypeScript SDK, results are consumed as an async iteration; note both the `for await` and the inner `await`:

```typescript
for await (const result of await client.messages.batches.results(
  messageBatch.id,
)) {
  console.log(result.result.type);
}
```

Here `client` is an `Anthropic` client and `messageBatch.id` identifies the batch. The usual loop body is a `switch` over these four values.

| `result.result.type` | Where to look | What to do |
|---|---|---|
| `"succeeded"` | `result.result.message` | Read the reply |
| `"errored"` | `result.result.error.error` | Inspect the error's `type` |
| `"canceled"` | Nothing further is needed | Record that the request was canceled |
| `"expired"` | Nothing further is needed | Resubmit the request |

**`"succeeded"`.** The model's reply is a message whose `content` holds blocks. Loop over `result.result.message.content`, keep the blocks where `block.type === "text"`, and take `block.text` from each.

**`"errored"`.** The API error sits two `error` levels deep, at `result.result.error.error`. If its `type` is `"invalid_request_error"`, the request failed validation and needs a fix before any retry. Any other `type` is handled as a server error, which is safe to retry.

**`"canceled"` and `"expired"`.** Neither is read for a reply, yet they call for different handling. An expired request is one to send again. A canceled result simply marks a request that was canceled, so logging it is enough.